# Zapier for Home Services: an overview

Zapier for Home Services is a plugin listed in the Claude marketplace. Its purpose is to run the office side of a home service business that uses Jobber, Housecall Pro or ServiceTitan. The listing describes that office work as four jobs: answering new leads, chasing open estimates, texting appointment reminders and getting more Google reviews.

The plugin is built for companies in six trades, namely plumbing, HVAC, roofing, electrical, cleaning and landscaping. A company can do a task once from a chat, or it can keep the task running as an automation.

Its reach goes beyond the three products that head the listing. Working through Zapier, the plugin also connects with JobNimbus, ServiceM8, Workiz, CompanyCam and QuickBooks Online. Leads, meaning prospective customers who have made an inquiry, can come from five named sources: Yelp, Angi, Thumbtack, CallRail and Facebook Lead Ads.

Six named components make up the plugin:

- `appointment-reminders`
- `estimate-follow-up`
- `google-reviews`
- `home-services-setup`
- `job-lookup`
- `new-lead-intake`

Four of these names correspond to the four office jobs. New leads belong to `new-lead-intake`, open estimates to `estimate-follow-up`, reminder texts to `appointment-reminders` and reviews to `google-reviews`. The other two, `home-services-setup` and `job-lookup`, deal with setting up Zapier and with finding records. Alongside the six components, the plugin includes an item called `SessionStart`, which runs when a session starts.